**No `thinking` field in my Messages API request means no thinking, right?**

That holds only for some models. Claude models sort into three groups by what happens when the `thinking` parameter is absent.

- **Always on:** adaptive thinking, where Claude chooses when and how much to think, is active and can't be switched off. Claude Opus 5.6 is an example.
- **On by default:** leaving out `thinking` gives adaptive thinking, and the request has to opt out explicitly. Claude Sonnet 5 is an example.
- **Off by default:** the model thinks only if the request sets `thinking`. Claude Opus 4.8 is an example.

Identical JSON can therefore behave differently once the model ID changes, so find the model's group before relying on an omitted parameter.